**Q: Can I pretty-print the JSON my MCP stdio server outputs? It's so much easier to read with indentation.**

A: No, multi-line JSON breaks the framing. The stdio transport of the Model Context Protocol (MCP), specification version 2026-07-28, uses the newline as the delimiter between messages, so every message occupies exactly one line and MUST NOT contain embedded newlines. Each of those lines holds a single JSON-RPC message, which is one request, one notification, or one response. Pretty-printed output spreads one message across several lines, which violates the rule. Serialize each message onto one line and end it with a newline. The same rule applies in both directions, to what the server writes on `stdout` and to what the client writes on the server's `stdin`.